**Does server-side fallback carry over to Microsoft Foundry?**

*We've been using server-side fallback on the Claude API, and we like getting refused requests retried on a second model. Part of our traffic is moving to Microsoft Foundry. Can we keep the same setup?*

No. Microsoft Foundry doesn't offer server-side fallback, the beta feature controlled by the `fallbacks` parameter. Its supported platforms are the Claude API and Claude Models on Google Cloud (Anthropic managed), both in beta. For your Foundry traffic, you have two options: use client-side fallback, or write your own retry logic for refused requests. Drop `fallbacks` from those requests as well, since Foundry answers the parameter with a 400 `invalid_request_error`.